A project-level CLAUDE.md file documents a repository's conventions, environment setup and project-specific behaviors for Claude Code, Anthropic's agentic coding tool. In the article "How to scale agentic coding across your engineering organization," Anthropic recommends checking this file into the repository root. Once it is there, everyone who works on the project automatically inherits the same configuration and context.